**Briefing: "Ship Code Faster with Claude Code on Vertex AI"**

"Ship Code Faster with Claude Code on Vertex AI" is a technical webinar that Anthropic offers on demand on its claude.com site. Its subject is Claude Code, which handles coding tasks, and how to build with it and access it on Vertex AI from Google Cloud. The stated purpose is to accelerate development workflows.

*Format.* The session walks through what Claude Code can do and how to set it up on Vertex AI. Live demonstrations show Claude Code working on real coding tasks end to end. Two speakers are featured: Ivan Nardini, Developer Relations Engineer (AI/ML) at Google Cloud, and Roy Arsan, Applied AI, Anthropic.

*Setup.* Getting Claude Code up and running on Vertex AI is one of the things the webinar sets out to teach. Three specific topics fall under it. The first is the difference between two authentication methods, OAuth and API keys. The second is how environment variables behave across sessions. The third is how to avoid silent auth conflicts, where "auth" is short for authentication.

*Architecture.* The webinar also aims to give clarity on feature availability between Claude Code and Vertex AI. The reason given for covering this is that developers can then "make architecture decisions without ambiguity."